**A misleading New project button**

Seeing **New project** in claude.ai chat or Cowork can lead a Team or Enterprise member to assume the organization has enabled Claude Code Projects. The same button makes classic projects, which group conversations and reference files without threads, so it proves nothing either way. The reliable test is the browser page claude.ai/code/projects/browse, which Enterprise **Standard** and **Chat** seats can also load. A missing **New project** button there means it's time to contact an Owner, since the public beta feature has to be on at the organization level.